Can the user answer without scrolling? That is the batch-size test for the setup interview of Anthropic's ai-governance-legal plugin (claude-for-legal repository). In numbers, a turn may hold no more than 2-3 answerable prompts, and subparts count individually, so bundling 5 subparts under one heading still makes 5 questions. Structured tap-through questions are favored where they are possible, since they need no scrolling or typing. These limits are part of the interview pacing rules in the `cold-start-interview` skill.